**Push-to-talk mode in Claude's voice mode**

Push-to-talk mode is one of two ways to talk in voice mode, Claude's spoken conversation feature. The user holds a button while speaking and releases it when done, which gives more control over when Claude listens. It is the better choice than the default hands-free mode, where Claude listens continuously, in noisy places such as busy streets and crowded rooms, when other people are talking nearby, or whenever Claude has trouble telling the user's voice from background sounds.